After spotting new names and URLs on Anthropic's developer sites, the lead of a farm irrigation scheduler opened a ticket titled "rename everything." It proposed a find-and-replace across the Claude API endpoints, request headers, environment variables, and SDK dependencies in the codebase.

The ticket can be closed without touching code. When Anthropic unified its developer offerings under the Claude brand on September 16, 2025, naming and URLs changed across the platform and documentation, but the developer interfaces remained the same. API endpoints, headers, environment variables, and SDKs all stayed as they were, and existing integrations continued working without any changes. What did change were names and addresses that people visit, such as Anthropic Console becoming Claude Console at platform.claude.com. The scheduler's deployment settings and API calls needed no edits for the rebrand.